**New to Managed Agents here. Once I've created an agent, what can I do with it over its lifetime?**

An agent in Claude Managed Agents (beta) is a reusable, versioned configuration that bundles the model, system prompt, tools, MCP servers, and skills. Besides referencing it by ID when you start a session, you have three lifecycle operations:

* **Update** generates a new agent version when the configuration changes. An update that changes nothing returns the existing version.
* **List versions** returns the full version history, so you can track changes over time.
* **Archive** makes the agent read-only. New sessions cannot reference it, but existing sessions continue to run.

Archiving cannot be undone, and the API rejects updates to an archived agent.